Whether a move to a newer Claude model works as a lever on cost or on quality depends on the workload being ordinary or frontier-hard. One bounded eval probe tells the two apart. Two measured migrations showed the contrast: a high new-generation tier at low effort met the minimum quality score on the ordinary workload and fell short on the frontier-hard one. That diagnostic first probe is the entry cell of the model × effort cost walk.